**Telling what the user asked for apart from the model they will get**

Suppose a Claude Code session is on Sonnet 5 and the user types `/model opus`. A hook that runs before the switch sees three values: the old model `"claude-sonnet-5"`, the new model `"claude-opus-5"`, and the alias `"opus"` as typed. In PreModelSwitch hook input (Claude Code v2.1.251 and later), these arrive as `from_model`, `to_model` and `requested_model`, in addition to the fields every hook gets. The third can also hold a complete model ID, and it is `null` when the default model was requested. Matchers are tested against the canonical name of the destination, the model in `to_model`.